**Q: My Claude prompt returns several fields at once. Can I hand the whole output to a judge model in my eval?**

Split it by field instead. Use code for every field it can check exactly, and give the LLM judge, a second model that decides whether an answer is right, only what is left.

Claude Academy's Introduction to Evals course does this for Meridian, a fictional engineering consultancy that extracts three fields from project reports. Code grades `project_id` by exact match because an ID is either right or wrong. It grades `schedule_status` the same way because the value can only be `on_track`, `at_risk`, or `delayed`. The `top_risk` sentence goes to the judge because the same risk can be worded many ways, except when its expected answer is `null`, which code checks.